**Printing the agent's reply and the tools it uses**

*Building a little terminal UI in Go on Claude Managed Agents. I'd like to show what the agent says, plus a line whenever it picks up a tool. Which fields do I read?*

Two event types on the session stream (Go SDK, beta namespace) give you this. `anthropic.BetaManagedAgentsAgentMessageEvent` holds the agent's text as a list of blocks in `event.Content`, and each block has a `Text` field. `anthropic.BetaManagedAgentsAgentToolUseEvent` names the tool in `event.Name`.

```go
for stream.Next() {
    switch event := stream.Current().AsAny().(type) {
    case anthropic.BetaManagedAgentsAgentMessageEvent:
        for _, block := range event.Content {
            fmt.Print(block.Text)
        }
    case anthropic.BetaManagedAgentsAgentToolUseEvent:
        fmt.Printf("\n[Using tool: %s]\n", event.Name)
    }
}
```

In this snippet, `stream` comes from `client.Beta.Sessions.Events.StreamEvents`. Range over all of `event.Content` so that every block of a message is printed.